New hires at a furniture retailer ask a small chat bot about the technology behind the storefront. A developer is filling in the bot's fact file, one record per Claude capability, and the record for letting Claude change product-description files still has an empty HIPAA field.

The capability is Claude Platform's text editor tool, which lets Claude view, create and edit text files. Its HIPAA status is Eligible: the tool is eligible for HIPAA readiness. The record should also carry the scope, because the applicable endpoint is `/v1/messages` (the Messages API) with the `text_editor` tool.

Zero data retention is a separate status and belongs in its own field. There the tool is also Eligible, but with the note that restrictions apply to Covered Models and the detail that it is a client-side tool run in the developer's environment.